A smart-home voice assistant has a "fast replies" switch that works on some Claude models and produces 400 errors on others. The switch sends the setting that turns thinking off:

```
thinking: {type: "disabled"}
```

The Claude Models API shows in advance which models accept it. In each model's `capabilities` object, `thinking.types.disabled` carries a `supported` value. It is `false` when the model rejects `"disabled"` with a 400 error, and the app should hide the switch for that model. On a model that doesn't support thinking at all, `supported` is `true`.

A `true` value is no guarantee of success. The API can still reject a `"disabled"` request for another reason, such as an effort level that the model doesn't allow with thinking off, so the assistant keeps its error handling in place.